**Code review: two specialist agents for Claude Managed Agents (Python SDK, beta)**

The change under review creates a researcher and a writer, both subagents of a coordinator that plans teaching units. `RESEARCHER_SYSTEM` and `WRITER_SYSTEM` hold their system prompts, and `client` is an `anthropic.Anthropic()` instance.

```python
MODEL = "claude-sonnet-5-5"
BETAS = ["managed-agents-2026-04-01"]

standards_researcher = client.beta.agents.create(
    name="standards_researcher",
    description="Finds the NGSS standards and documented misconceptions for a science topic.",
    model={"id": MODEL, "effort": "high"},
    system=RESEARCHER_SYSTEM,
    tools=[{"type": "agent_toolset_20260401",
            "configs": [{"name": "web_search"}, {"name": "web_fetch"}]}],
    betas=BETAS,
)

lesson_writer = client.beta.agents.create(
    name="lesson_writer",
    description="Drafts a day-by-day lesson sequence from standards and misconceptions.",
    model={"id": MODEL},
    system=WRITER_SYSTEM,
    tools=[{"type": "agent_toolset_20260401",
            "configs": [{"name": "web_search", "enabled": False},
                        {"name": "web_fetch", "enabled": False}]}],
    betas=BETAS,
)
```

**Researcher's `model` object.** Placing `effort` beside `id` is correct, since the field that sets how hard Claude works per inference call belongs inside `model`. The bare string `"high"` is valid, and `{"type": "high"}` would be accepted as well. The remaining levels are `low`, `medium`, `xhigh` and `max`.

**Risk if `MODEL` changes.** Some models do not take every level. An unsupported pairing fails in `client.beta.agents.create` itself, so anyone swapping the model should expect the rejection at creation time.

**Researcher's tools.** Listing `web_search` and `web_fetch` in the `configs` of `agent_toolset_20260401` matches a role whose job is to search.

**Writer's tools.** Turning both web tools off with `"enabled": False` is the right call. The writer then drafts from the researcher's vetted findings, which the coordinator passes along, and cannot substitute whatever a new search happens to return.

Approved as written.